Under memory pressure, Claude Code automatically reaps background shell commands that are sitting idle. This behavior was introduced in version 2.1.193 of Anthropic's agentic coding tool. A user who does not want idle background commands reaped in this way can opt out with an environment variable, by setting `CLAUDE_CODE_DISABLE_BG_SHELL_PRESSURE_REAP=1`.